Fatima builds internal tools and runs Claude Code in a first-party session with telemetry disabled. One of her MCP (Model Context Protocol) servers, marked `alwaysLoad`, is slow to start and often finishes connecting after she has begun the conversation. On older versions Claude then spent an extra step searching for that server's tools, so she got into the habit of waiting before sending her first prompt.

Claude Code 2.1.269 (September 11, 2026) improved this case. In first-party sessions with telemetry disabled, an `alwaysLoad` MCP server that finishes connecting mid-conversation became usable on the next turn without a tool-search round trip.

Fatima can start typing right away. Once the server has connected, it is usable from the following turn. Foundry and Claude Platform on AWS sessions received the same improvement later, in version 2.1.271 (September 14, 2026).